**Timeline: How Anthropic's Monday Sales Digest Came About**

Adam Ward, a field marketer on Anthropic's marketing team, published an article on August 24, 2026 about using Claude Code to turn one weekly sales report into a personalized Monday briefing for every account executive he supports. By his account, the project moved through these stages.

**The stand-up era.** Ward held a 15-minute meeting with sales every Monday morning. He spent Sunday evenings gathering updates from across the business and building slides, then presented them live and posted the deck in Slack. Once he supported several sales teams, the routine could not keep pace, and the updates lost value because he had no time to choose the right opportunities for each team.

**The hackathon hour.** Anthropic's marketers organized a hackathon, time set aside to rebuild repeatable processes and workflows with Claude Code. Ward and his team gave the sales-update problem an hour, which he says "made all the difference."

**The pilot.** One sales team of 10 people agreed to be the test group. A small audience felt less daunting if errors appeared, and its members had committed to giving feedback. When the first week ended, the prompt contained nine content rules, each traceable to a comment from a seller or a manager.

**The full rollout.** Ward extended the digest to every team he supports, and at the time of his article field marketing ran it for all of sales. Account executives in several sales segments received a Slack direct message each Monday morning with three priority actions, field events for their accounts, contacts already registered for upcoming webinars, marketing content to share, and other follow-up suggestions. Every message was built from the recipient's own account list, so no two matched.